**Q: How do I tell Claude Code where my OpenTelemetry collector lives?**

Set `OTEL_EXPORTER_OTLP_ENDPOINT` to the collector's address and `OTEL_EXPORTER_OTLP_PROTOCOL` to the protocol it speaks. Both are general settings for the OTLP exporter and apply to all signals, so one pair covers metrics and logs together. The protocol can be `grpc`, `http/json` or `http/protobuf`.

```bash
export CLAUDE_CODE_ENABLE_TELEMETRY=1
export OTEL_METRICS_EXPORTER=otlp
export OTEL_LOGS_EXPORTER=otlp
export OTEL_EXPORTER_OTLP_PROTOCOL=grpc
export OTEL_EXPORTER_OTLP_ENDPOINT=http://localhost:4317
```

One exception applies. If an administrator set **OTLP endpoint** under **Telemetry & updates** in the Enterprise Admin Console, terminal sessions that export to that collector don't follow your endpoint or protocol variables.